**Is keeping thinking blocks after compaction generally available yet, and which API do I call for it?**

It's in beta, and only on select Claude models. Compaction with preserved thinking covers this case: the API replaces older messages with a summary block, and the thinking blocks in the turns you keep after that block can stay valid when you send them back. Every supported platform offers it through the Messages API with beta status. In Anthropic's Python SDK, the calls go through `client.beta.messages.create`, with `compact-2026-09-04` in `betas`. Confirm your model for your platform first, since the lists vary: the Claude API lists nine models, while Amazon Bedrock lists four.